**Why is my fallback credit refused with a 400?**

Code in a Claude Managed Agents sandbox with `limited` networking sends a Messages API request that redeems a fallback credit. It comes back 400. Do I have options?

**Answer:** You have two. In Claude Managed Agents (beta), a Messages API request that redeems a fallback credit from a `limited` cloud sandbox is rejected with status 400. Confirm that this is your case by checking that the message includes this text:

```
cannot be redeemed from a sandbox with restricted network access; retry without it
```

One fix is to move the Messages API call out of the sandbox. The other, once you have received this 400, is to send the request again without the credit.